No error at upload, followed by failure on each request, is the pattern that one wrong kind of certificate authority (CA) produces on an MCP tunnel in Claude Enterprise. The failures happen when the tunnel has no other CA. Because the tunnel requires a private, self-signed root, check whether the certificate that you uploaded really is one. If it is an intermediate CA, it doesn't meet the type requirement, even though the upload accepted it.